The `freeze-shas` input of `bump-plugin-shas` (anthropics/claude-plugins-community), which holds pinned plugins at their current SHA, reports names it cannot apply. If a listed name matches no pinned entry, or falls outside the pattern `[a-z0-9-]{2,64}`, the action emits a workflow `::warning`. In that case the pin is not protected. The warning exists so that a mistyped freeze cannot fail silently.